While writing her own parser for Claude's piece-by-piece replies, Amara, who builds software for a veterinary clinic chain, assumed that every incoming fragment would be plain text. She wants to know whether another kind exists before she ships.

It does. In streamed Claude API responses, the incremental updates to a content block are called deltas, and they carry a type. The reference answers in the Claude Cookbook guide "Retrieval augmented generation" (July 2, 2024) named two delta types: `text_delta` and `input_json_delta`. In that guide's recorded run, the Claude 3.5 Sonnet judge failed an answer that named the text type and left the second one unspecified.

Amara's parser should therefore check each delta's type and give `text_delta` and `input_json_delta` separate branches. She should also bear in mind that this list of two dates from July 2024.